Kwame's team ships one incident-triage agent in several forms: a laptop tool, a hosted service with a public address, and a build that talks to a serverless backend. A single way of learning about new incidents never fits all of them.

The Model Context Protocol Events extension, proposed in SEP-3415 (created 2026-10-05, Final), addresses this with three delivery modes: poll (`events/poll`), push (`events/stream`) and webhook (`events/subscribe`). Offering three departs from MCP's usual stance of one way to do a thing. The reason is that the deployment topologies events must reach are disjoint, so dropping any mode would strand real users.

The accepted cost is roughly three times the specification and SDK surface, two cursor placements and two subscription lifecycles. Kwame calls `events/list`, reads the modes that each event type advertises, and picks one per deployment. None is mandatory.